If a summarization job over a large dataset can wait for its answers, the same Messages requests can run for half the standard Claude API price. It makes no difference whether the job is heavy on input tokens or on output tokens, because the 50 percent reduction is identical for both and also extends to any special tokens. That pricing comes from submitting the requests through the Message Batches API.